**Q: We like reproducible deploys. Where does cma-sandboxes pull its images from, and can I lock them down harder than a tag?**

The cma-sandboxes Helm chart from anthropics/anthropic-cli uses two images. By default, both come from `us-docker.pkg.dev/anthropic-public-registry/sandboxes`, at the same version as the chart itself.

Four values change that behaviour:

- `image.registry` selects a different registry.
- `image.tag` selects a version other than the chart's own.
- `image.dispatcherDigest` pins the dispatcher image by digest.
- `image.sandboxDigest` pins the sandbox image by digest.

For your case, set the two digest values, one per image. If you set none of the four, the image version follows the chart version that you install, so choosing a different chart version also chooses different image versions.